**Creating a subscription, consumable, or one-time purchase in RevenueCat**

A monthly subscription can be created in a RevenueCat in-app purchase backend from Claude Code by typing:

```
/rc:create-product subscription monthly
```

Subscriptions are only one of the supported kinds, since the same guided process also covers consumables and one-time purchases. The slash command behind it is `/rc:create-product`, part of the RevenueCat plugin for Claude Code.